A procurement analyst is writing one-paragraph summaries of several Claude add-ons for a vendor comparison sheet. For each one she records how the product describes its own design, in its own words.

For the DataGrail plugin, the Claude marketplace listing supplies the entry. It says the plugin is built on a "No-Compromise" architecture, and it attaches three assurances to that name:

- single-tenant isolation
- human-governed actions
- zero training on customer data

The listing states that the architecture "ensures" all three. Because these are claims made in DataGrail's listing, the analyst writes them that way: according to its listing, the DataGrail plugin ensures single-tenant isolation, human-governed actions and zero training on customer data. She keeps "No-Compromise" in quotation marks, as the listing does, and notes the plugin's purpose of automating privacy operations tasks within Claude.